**Web content as a risk to a browsing agent**

Injected text on a webpage can try to steer an agent toward an internal service, toward files stored on the host, or toward an action with real consequences. A page itself can make the same attempts. The exposure exists because whatever the model reads shapes what it does next, which holds for `claude-opus-5-6` and the other models that support the feature. On Claude Platform, this is the reason to add protections such as a URL policy, network egress rules and host isolation around the browser toolset, which is in beta in the Python and TypeScript SDKs.